**Policy changes that wait for the next Claude Code launch**

An administrator who deletes a variable from the `env` block, changes the `model` key, or edits OpenTelemetry exporter configuration should not expect developers' open Claude Code sessions to reflect it; those updates are among the ones that apply only when Claude Code next launches. Most other changes arrive in active sessions without a restart. This is how updates behave in server-managed settings, the organization configuration that Claude Code fetches from Anthropic's servers.